**Q: So I've sent my plugin off to the Claude directory and now I'm wondering what happens on my side. Do I get any visibility while I wait, or feedback on what to fix?**

You get both, inside the directory submission portal, the developer portal Anthropic announced on September 25, 2026 for submitting plugins to the Claude directory. The portal shows three things about your submission:

- where your plugin is in the review process,
- the results from the safety scan,
- recommended changes.

The safety scan is the one that runs on each submission as soon as you submit it, as part of the portal's auto-validation.